**Admin API sequence for a new EFS bucket**

The Admin API changes a workspace's customer-owned Amazon S3 bucket in Enterprise Frontier Safeguards (EFS, beta on Claude Platform) through three calls in order. Register the new bucket, activate it, and then send the attach request carrying the new bucket's ID. Check the workspace's `transcripts_storage` field, found at `inference_data_privacy.transcripts_storage`, before sending the attach. If it names the old bucket, set it to the new bucket's ID inside that same attach request.